**Glossary: looking back at agent behavior in Claude Managed Agents**

**Claude Managed Agents.** The beta product in which these terms apply. Requests use the beta header `managed-agents-2026-04-01`. The beta is offered on four platforms: Amazon Bedrock, the Claude API, Claude Models on Google Cloud (Anthropic managed), and Claude Platform on AWS.

**Session viewer.** The part of the Claude Console that shows what an agent did in a session.

**`evaluated_permission`.** A field that lets you find tool calls that the server denied or paused. It appears on three event types: `agent.tool_use`, `agent.mcp_tool_use`, and `agent.custom_tool_use`. Java and PHP spell it `evaluatedPermission`, and C# and Go spell it `EvaluatedPermission`.

**Thread events.** The events of an individual thread in a multiagent session. When you search such a session for denied or paused tool calls, list each thread's events as well.

**Offline reviewer.** An optional job that you run yourself, apart from the sessions that it reviews. It reads each session's events after they are written. Long sessions contain more events than a person can read, so the job has Claude do the reading, and the review flags behavior beyond what you granted the agent. Where `evaluated_permission` answers the narrow question of which calls were denied or paused, the reviewer addresses whether the agent went past its grant.

**Security review recipe.** The Claude Cookbook recipe for building an offline reviewer. It supplies a review prompt, setup steps, and working code.